**Q: What exact OpenSSL invocation should I use to test that a Claude Enterprise MCP tunnel server cert chains to my CA?**

Use OpenSSL 3, in the directory where you keep `ca.crt` (your certificate authority's certificate) and `tls.crt` (the server certificate):

```bash
openssl verify -CAfile ca.crt -no-CApath -no-CAstore -x509_strict -purpose sslserver \
  -auth_level 2 -verify_hostname docs.abc123.tunnel.anthropic.com tls.crt
```

Swap `docs.abc123.tunnel.anthropic.com` for the hostname of one of your tunnel's routes. The trust check passes when the command prints `tls.crt: OK`. It is one of three checks, alongside hostnames and key, and it reads only local files. An Owner still has to confirm that the CA is active on the MCP tunnel, unless you added it earlier in the same task.